# How to get a project MCP server running in Claude Code

An MCP server supplies extra tools to Claude Code. These steps cover a project server that runs locally as a stdio server. The `/mcp` command shows connected servers and their status along the way.

1. **Put the file at the repository root.** Claude Code never loads project servers from a file under `.claude/`.

   ```
   my-repo/.mcp.json           loads
   my-repo/.claude/.mcp.json   never loads
   ```

2. **Name the key `mcpServers`.** If you copied entries from VS Code's `mcp.json`, rename its top-level `servers` key, because servers under that key do not load either.

3. **Use absolute paths for local scripts.** A relative file path in `command` or `args` can make the server start from one directory and fail from another. Executables on your `PATH`, such as `npx` or `uvx`, need no change.

   ```
   Fragile:   "command": "./scripts/run-server.sh"
   Reliable:  "command": "/home/dev/my-repo/scripts/run-server.sh"
   As-is:     "command": "npx"
   ```

4. **Declare the environment variables the server needs.** A stdio server receives Claude Code's own environment, minus the variables that Claude Code strips from subprocesses. A variable that is missing from that environment and from the server's config entry never reaches the server. Set `env` inside the server's own entry in `.mcp.json`, which works regardless of the launch environment or workspace trust.

5. **Approve the server.** A project server's tools do not appear if you have not yet approved it or if you rejected it when asked. Approving it resolves that case.